# Decision Guide: Search First, or Give Claude a Search Tool?

An app built on the Claude API that answers questions from its own documents can retrieve them in two ways. It can run one search and then call Claude with the results. Or it can give Claude a tool that searches the documents, in which case Claude chooses when to search and writes the search terms, while the app carries out each search.

**The deciding question:** can one search find everything that this feature's questions need?

| | Search first | Let Claude search with a tool |
|---|---|---|
| Suits | Questions all on one topic | Questions about anything |
| Example feature | Help box on a store's returns page | The store's support chat |
| Requests to Claude | One | Two for a single search, and another for each further search |
| Speed | Quick answer | Longer wait |
| Drawback | Can miss documents when a question needs several searches | The extra requests |

**If one search is enough,** search first. "How do I return an order?" is covered by a single search for returns, and the customer gets a fast answer from a single request.

**If one search is not enough,** provide the tool. "My blender broke. Can I return it, or is it covered by the warranty?" calls for articles on two subjects, and one search made in advance might not find both kinds. Claude can look up returns and then search again for the warranty, which produces an answer that covers the whole question. The cost is time, because every search Claude asks for means the app must send another request with the findings.

Since an app can't predict what each customer will type, it usually makes this choice feature by feature, based on the kind of questions each feature receives.